**Reading the complete output of a project task**

To read everything that came out of a task in Claude Code Projects, go to the thread, the session that did the work, since that is where the complete results are kept. You reach it by clicking the entry that appeared in the project conversation when the thread started. If you only need the files it generated, there's a second location: the **Context** tab of the project. Pro, Max, Ultra, Team, and Enterprise plans have Projects in public beta.